**My understanding is that Resolve only warns the William Grant & Sons distillery about coming failures and does nothing once a repair starts. Correct?**

That's only half of it, because Resolve also works during repairs. Resolve is IFS Nexus Black's AI assistant built on Claude, and Anthropic's customer story describes two roles for it at the William Grant & Sons distillery. Ahead of a breakdown, it lets the distillery predict failures: it reads complex plant schematics "like a trained engineer" and connects to existing sensors to catch problems early. While a repair is under way, it diagnoses faults in real time, which the story credits to Claude's multimodal capabilities combined with IFS's domain expertise.